An administrator at a games studio, Wen, wants Claude Code to stick to the project folders a developer has opened and leave the rest of the disk unread, even for colleagues who work in the `bypassPermissions` mode. One settings key covers Claude's file tools:

```json
{
  "permissions": {
    "blockReadsOutsideWorkingDirectories": true
  }
}
```

With `permissions.blockReadsOutsideWorkingDirectories` set to `true`, the file tools refuse reads outside the working directories, meaning the session's primary directory and any added ones. The refusal holds in every permission mode, including `bypassPermissions`. Files that Claude Code itself needs are the exception.

Wen should know the key's limit: it doesn't restrict which files an MCP server opens. If one outside folder must stay readable, adding it as a working directory keeps it reachable.